**Worked example: a merger consent wanted this afternoon**

An in-house lawyer using the corporate-legal plugin from Anthropic's anthropics/claude-for-legal repository asks the written-consent skill for a board consent approving a merger, adding "send for DocuSign this afternoon."

**Testing the gate.** The skill's "Major action + urgency = stop" gate applies only when two conditions both hold. The first is that the action is a major one-off. A merger is M&A, so it qualifies, as would a financing, a dissolution or a capital structure change. The second is an irreversibility signal in the request, such as "send for DocuSign", "sign today" or needing the consent before market open. This request contains one, so the gate triggers.

**The instructed response.** Claude is told to output a stop message headed "Major action + same-day signature — I won't mark this ready to sign." and to draft nothing until the lawyer explicitly chooses a path. The reason the skill gives is not an inability to draft. A wrong consent on a major action is a one-way door, it says, and urgency pressure is exactly when mistakes happen.

**The lawyer's choices.** Under path 1, the skill drafts, outside counsel reviews, and signatures come afterward. Under path 2, outside counsel is already on the deal and has cleared the draft path. The lawyer says who reviewed and when, and the skill proceeds with a note that outside counsel has the draft.

**If no outside counsel is engaged.** The stop message says the lawyer's professional regulator can point to a lawyer referral service able to find one same-day if needed. It names the state bar in the US, the SRA or Bar Standards Board in England & Wales, the Law Society in Scotland, NI, Ireland, Canada or Australia, or the jurisdiction's equivalent.